**Q: We're on Infor M3. I assume the Claude for Manufacturing morning report pulls standard cost per part straight from M3?**

It doesn't, because Infor M3 gives no standard cost per part, according to the `daily-production-report` skill in the Claude for Manufacturing plugin. The skill normally names the ERP as its source for standard cost, and it works with Oracle NetSuite or Infor M3 when connected. In the M3 case it follows the cost read order in the plant profile instead. The plant profile is the plant's setup record, which the skill reads at `profile_path`. The skill cites the plugin's `shared/erp-connectors.md` file for this point about M3.